**Briefing: AI Governance for Retailers**

*The requirement.* Anthropic's Enterprise AI Transformation Guide for Retail says retail AI governance must address privacy regulations and consumer protection standards while enabling rapid experimentation and innovation. The governance framework it describes covers four areas.

*Customer data privacy.* This area includes regulations such as GDPR and CCPA/CPRA. The guide advises working with the legal team to define requirements specific to the retailer's markets and jurisdictions, and maintaining audit trails that show consent status when personalizing experiences.

*Brand safety.* AI-generated product descriptions, marketing and social media content should align with the brand's voice, values and quality standards. Four best practices are listed: establishing approval workflows for customer-facing AI outputs, defining brand voice guidelines and examples for AI training, monitoring for off-brand content or messaging inconsistencies, and implementing quality scoring for AI-generated content.

*Accessibility.* For ADA/WCAG compliance, the guide says AI chatbots, product recommendation interfaces and voice assistants must work with screen readers, support keyboard navigation and meet accessibility standards. Accessibility testing belongs in the AI pilot phase and should not be an afterthought.

*Advertising standards.* Under FTC requirements as the guide describes them, AI-generated marketing claims must be accurate, endorsements must be disclosed, and sponsored content must be transparent. It recommends human review of AI-generated marketing content before publication, along with clear brand guidelines for AI to prevent inaccurate product claims or synthetic reviews.

*Anthropic's own position.* In the guide, Anthropic writes that "AI governance is core to Anthropic's DNA" and says it was one of the first AI companies to achieve ISO 42001 certification for responsible AI.